**Does it matter whether our Google Cloud deployment is Anthropic managed or Google managed when we pick the Claude Haiku 5.5 ID? We also have a small Microsoft Foundry project.**

It mattered for Claude Haiku 4.5 and stops mattering for Claude Haiku 5.5. With Claude Models on Google Cloud, the Anthropic managed offering names the older model `claude-haiku-4-5-20251001`, and the Google managed offering names it `claude-haiku-4-5@20251001`. Each of those becomes `claude-haiku-5-5`. Your Microsoft Foundry project ends up on the same string, starting from `claude-haiku-4-5`, and Claude Platform on AWS makes that identical change from `claude-haiku-4-5` to `claude-haiku-5-5`. Amazon Bedrock is the platform where the Claude Haiku 5.5 ID looks different, so don't extend this rule to it.